ZDR, short for zero data retention, covers async tools on the Claude Messages API, with restrictions that apply to Covered Models. Async tools let an application leave a slow call running and send the result later; used without a message thread, they add no storage of their own. Message threads are the exception, because a thread isn't ZDR eligible. On a thread, the thread's own retention governs the whole conversation, and that includes the calls still running.